A graduate student is ready to give up a few stray files just to get her research poster off claude.ai/design, but skipping them doesn't help. The banner at the top of the project reads "This project can't move yet."

Standalone Claude Design shows that message when a project can't move to Claude even without its problem files. Nothing in the project changes while it is blocked. She clears it in three steps:

1. Click "See what's in the way."
2. Fix what's listed.
3. Click "Check again."

Fixing files in the standalone version requires a paid plan, and she should download the project first to keep a copy of anything she removes. The standalone site closes on December 14, 2026.